A verifier that wants a Claude Tag token's organization or agent without parsing the subject string can read each part from its own claim. The Claude organization ID from the subject's `org/` segment is repeated in `tenant`, a name that does not refer to any cloud or identity provider's tenant. The ID from the `agent/` segment is repeated in `agent_id`. An ID starting with `capp_` identifies the connection's bundle and appears, for information only, in `profile_id`. These three accompany `iss`, `sub`, `aud`, `iat`, `nbf`, `exp` and `jti`.